To show webinar questions and answers as they arrive, a Zoom Meeting SDK web app listens for two events:

```javascript
client.on('question-created', (payload) => {
  console.log('New question:', payload.question.text);
});

client.on('answer-created', (payload) => {
  console.log('Answer:', payload.answer.text);
});
```

Posting a public question uses `askQuestion(text, false)`, and replying uses `answerQuestion(questionId, text)`, a call limited to panelists and hosts. The app can check availability with `isQAEnabled()` and fetch the full list with `getAllQuestions()`. All four methods belong to the Q&A client from `client.getQAClient()`, as laid out in the webinars reference of the Zoom plugin for Claude.